# Modal Connector for Claude: Acting, Inspecting and Reading Docs Compared

The Modal connector lets Claude work in a user's Modal workspace. Its capabilities fall into three kinds, which differ in whether Claude is doing work, looking at existing work, or consulting documentation.

| Kind of work | What Claude can do through the Modal connector |
|---|---|
| Acting | Run code on GPUs and CPUs, deploy and update apps, start Sandboxes, build images, and move files in and out of Volumes |
| Inspecting | List the user's apps and check on running function calls and Sandboxes |
| Reading documentation | Search the Modal docs while it works |

Sandboxes, one of Modal's named resources, appear in two rows: Claude can start a Sandbox and can also check on running ones. Apps appear twice as well, since Claude can deploy and update them and can also list the apps the user has. File movement with Volumes, another Modal resource, runs in both directions, in and out.

The connector provides six tools. Grouped by the shared parts of their names, they are:

- Three docs tools: `modal_docs_fetch`, `modal_docs_list` and `modal_docs_search`.
- One environment tool: `modal_environment_info`.
- Two exec tools: `modal_exec_bash` and `modal_exec_python`.

Half of the six tool names refer to the Modal docs, and the two exec tools are named for Bash and Python. Every tool name begins with the prefix `modal_`.